A geography teacher has an idea for a lesson: let students walk through their own city in Minecraft. Her question, as she puts it, is how to get the online map she uses every day into the game.

Requests like hers are what real-city-map-design-for-minecraft is described as covering. It is one of the two components of Real City Map Design for Minecraft, Pagespool's plugin on the Claude marketplace. Its description says to use it when someone wants a real town, city, neighborhood, street or landmark in Minecraft, or asks how to get a real map, Google Maps or OpenStreetMap into the game. A person's hometown to walk through is given as one example.

Per Pagespool's listing, the teacher would name her town and get a world with its real streets, houses and hills. The plugin is not an official Minecraft product.